As a drill, the infrastructure team behind a wedding-planning assistant proposes disabling its encryption key for an hour on a weekday, assuming that venues using the assistant won't notice and that everything in storage will go dark.

Both assumptions are wrong for Enterprise Frontier Safeguards (EFS), the beta (Preview on Google Cloud) that keeps retained Claude prompts and responses in a platform's own Cloud Storage bucket. Disabling the platform's key cuts off access to the encrypted records, which are the encrypted copies of prompts and responses. It also stops end customers' requests, so the venues would lose service during the drill. The key does not protect Safety Cases or the readable text copies of flagged prompts and responses; those use the bucket's own encryption. Creating the key is optional, and a platform can run EFS on Google Cloud without one.